**The Storage window in Claude Desktop on 3P**

The **Storage** window shows how much disk space Claude uses on the device in Claude Desktop on third-party (3P). It requires Claude Desktop 3.6556.1 or later. To open it, a user goes to **Settings > Desktop app** and clicks **Manage** next to **Storage**. Entering `/storage` in the message box of the Claude tab or the Code tab opens the same window.